**I'm writing input validation for a wrapper around Claude Managed Agents streams. What makes the API reject `event_deltas[]`?**

Two conditions return a 400 error on the stream request. The first is an unsupported value: `event_deltas[]`, the query parameter that opts a connection in to the beta live preview feature, accepts only `agent.message` and `agent.thinking`. Passing another event type, such as `session.status_running`, fails. The second is volume: a request with more than 100 values is refused. A check in Python could look like this:

```python
ALLOWED = {"agent.message", "agent.thinking"}

def check_event_deltas(values):
    if len(values) > 100 or not set(values) <= ALLOWED:
        raise ValueError("event_deltas[] would return a 400 error")
```